The placement rule for mid-conversation system messages covers any `"role": "system"` entry in Claude Messages API `messages` that holds `text`, `tool_addition`, or `tool_removal` blocks. Directly before it must be a `user` turn, including one that carries `tool_result` blocks, or an `assistant` turn that ends in a server tool result. Directly after it must be an `assistant` turn, unless the system message ends the array. Every other position returns a 400 error, including the gap between an `assistant` `tool_use` block and the `tool_result` that answers it.